`browser_toolset_20260801` is the first version of the browser use tool, while `computer_toolset_20260801` is the stable successor, with no beta header, to the beta `computer_20251124` and `computer_20250124`. Those earlier versions are available on the models listed for them. Both toolsets are client toolsets, single `tools` entries with Anthropic-defined members, for the Claude Messages API. They aren't currently available as agent tools in Claude Managed Agents, which provides its own built-in agent toolset, MCP toolsets and custom tools.